**How to Start Working with the Adspirer Social Ads Commands**

Adspirer's plugin for Claude, Adspirer Social Ads, runs Meta Ads (Facebook and Instagram) and TikTok Ads through Adspirer's hosted Social Ads MCP server. It ships with four slash commands. One reasonable order for a first session follows, with each command's purpose as its marketplace listing states it.

**1. Connect accounts.**

```
/setup
```

This links Meta Ads and TikTok Ads to Adspirer, lets you pick which accounts to work on, and gives you a first look at what is currently running.

**2. Confirm the connection.**

```
/status
```

Run this to see which Meta and TikTok ad accounts are connected and active on Adspirer Social Ads. It also shows how much of your plan's usage remains.

**3. Get a scorecard.**

```
/performance-review
```

The result is a read-only scorecard for your Meta and TikTok campaigns. Results are set against the previous period, and the scorecard names the top problems and the next actions.

**4. Look for spend that is not converting.**

```
/wasted-spend
```

This command searches Meta and TikTok spend for money that produces no conversions, in places such as campaigns, ad sets, placements and tired creatives. It then proposes fixes, which are applied only after you approve them.

Steps 3 and 4 differ in what can follow from them. `/performance-review` is read-only, while `/wasted-spend` can lead to account changes once you give approval.